When Claude Code exports OpenTelemetry traces and logs, the prompts that users write come through redacted unless someone opts in. To see the actual prompt text in that telemetry, set `OTEL_LOG_USER_PROMPTS` to `1`. Location matters, because project and local settings can't switch prompt capture on; Claude Code ignores the variable in those files except for off values. Put it in your shell, managed settings, or user settings instead, for example under the `env` key:

```json
{
  "env": {
    "OTEL_LOG_USER_PROMPTS": "1"
  }
}
```